Code that parses the queue statistics of a self-hosted Claude Managed Agents environment can expect four data fields: `depth`, `pending`, `oldest_queued_at` and `workers_polling`. They arrive in the response to the beta `stats` call on the environment's work queue. That control-plane call authenticates with `x-api-key` and belongs outside the worker host, where the organization-scoped key is safe from agent tool calls. Alongside the four fields, the response has a `type` whose value is `"work_queue_stats"`.